**Result events and their call ID fields**

`user.custom_tool_result`, `agent.tool_result`, `user.tool_result` and `agent.mcp_tool_result` each mark a call as closed, meaning that it has a result. A Python client for a Claude Managed Agents session with async tools (the agent works while calls run) collects their IDs and skips closed calls. A custom tool should also confirm that its call is still open before any step that can't be undone.

```python
def note_result(event) -> None:
    if event.type == "user.custom_tool_result":
        closed.add(event.custom_tool_use_id)
    elif event.type in ("agent.tool_result", "user.tool_result"):
        closed.add(event.tool_use_id)
    elif event.type == "agent.mcp_tool_result":
        closed.add(event.mcp_tool_use_id)
```